**The `gate = "app"` setting in pr-review-crew**

`gate = "app"` is the setting, placed under `[review]`, that turns on the hard gate in Anthropic's pr-review-crew quickstart, where your own GitHub App rather than GitHub Actions sets the approval check.

```toml
[review]
gate = "app"
```

Alongside it, pin the required check `review-crew / people` to your App. Keep the rule that branches must be up to date before merging, because the App does its counting from the same GitHub list of changed files that the crew uses.